**Claude Cookbook citations example: passing several documents**

The Claude Cookbook citations example, published March 14, 2024, sends multiple citable documents through `client.messages.create` in the Anthropic Python SDK. The list of document blocks is the content of one user message. A second user message holds the question as a text block, and a system prompt (shortened here) describes the support-bot role. `documents` is the list of blocks with citations enabled, and `QUESTION` is the user's question.

```python
custom_content_response = client.messages.create(
    model="claude-sonnet-5-5",
    max_tokens=2048,
    system="You are a customer support bot working for PetWorld.",
    messages=[
        {"role": "user", "content": documents},
        {
            "role": "user",
            "content": [{"type": "text", "text": f"Here is the user's question: {QUESTION}"}],
        },
    ],
)
```